**Q: I asked Claude Science to find papers on my topic, and Claude suggested a connector to me. I hadn't asked for one. Is that normal?**

Yes, that's normal. When you look for papers with Claude Science, Claude may offer you connectors that search papers in your field. A connector lets Claude use an outside service, and in this case the service is one for searching the literature.

Claude won't necessarily make such an offer every time you search. Finding and checking papers is part of what the **Claude Science** plugin covers, and the Biomedical literature plugin in **Claude Science: Life sciences** covers PubMed and bioRxiv.